**Q: If I pass `workspace_ids[]` when listing telemetry destinations on the Claude API, I'll only get the enabled ones, right?**

No. The `workspace_ids[]` filter of List Telemetry Destinations (`GET /v1/organizations/telemetry_destinations`) selects by which workspaces a destination covers, not by the destination's state. Destinations in either state can match, so the results are not limited to those whose state is `enabled`.

Each destination in the response has a `state` object, such as:

```json
"state": {
  "type": "enabled"
}
```

If you want only the enabled destinations for a workspace, read `state.type` on each item in `data` and keep the ones where it is `enabled`.